Nobody has reviewed the class-pass page at Hamid's climbing gym for a year. His member chatbot on the Claude API still needs to answer from it, and he wants members told that it might be stale without editing a disclaimer into the page.

With the citations feature, which ties answers to supplied text, he can attach a warning in the document's `context` field. Claude can use that warning to inform its response, but the warning itself is not cited. The Claude Cookbook does this for a loyalty program article with `claude-sonnet-5-5`. Hamid reuses its wording in the Anthropic Python SDK, with `page_text` holding his page:

```python
document = {
    "type": "document",
    "source": {"type": "text", "media_type": "text/plain", "data": page_text},
    "title": "Class Passes",
    "context": "WARNING: This article has not been updated in 12 months. Content may be out of date. Be sure to inform the user this content may be incorrect after providing guidance.",
    "citations": {"enabled": True},
}
```